A user of the IP Counsel (ip-legal) plugin may have a filled-in practice profile sitting at the old cache location, `~/.claude/plugins/cache/claude-for-legal/ip-legal/*/CLAUDE.md`, and nothing at the config location, `~/.claude/plugins/config/claude-for-legal/ip-legal/CLAUDE.md`. Under those two conditions Claude's instructions are to copy the file to the config location and let the user see what moved. This is the migration step of the `cold-start-interview` skill in Anthropic's anthropics/claude-for-legal repository.